**Fifty tokens reported, 200,050 tokens sent**

Asking a 50-token question about a cached 200k-token document puts 200,050 tokens of input through the Claude API, yet one usage field shows just 50. That field is `input_tokens`, which under prompt caching counts nothing but the uncached tokens following the last cache breakpoint. The document appears as 200,000 in `cache_read_input_tokens`, with `cache_creation_input_tokens` at 0. Cost tracking and rate limit tracking both need all three added together:

```text
total_input_tokens = cache_read_input_tokens + cache_creation_input_tokens + input_tokens
```